Compliance checklists, requirement matrices, annotated outlines, proposal workbooks and draft responses are five kinds of output that can be produced from government solicitations and amendments with the GovTribe plugin for Claude. Proposal compliance work is the stated use of the skill that makes them. Within the plugin's listing in the Claude marketplace, that skill appears as `govtribe-proposal-workflows`.